Six weeks into the knee routine that Claude built for him, Ibrahim, a postal carrier, finishes every set without much effort. He is considering starting over with a new search for harder exercises.

He can continue the conversation with Claude instead, because Claude can adapt an existing routine as his situation changes. It can progress the difficulty, swap exercises that aren't working, or scale back after a setback. Ibrahim asks for a progression:

```
These exercises are getting easier—I can do the full sets without much effort now. Progress this routine to the next level: harder variations, more resistance, or additional exercises that build on what I've mastered. Keep it appropriate for continuing knee rehab.
```

Because this routine is for injury recovery, Ibrahim should show the revised version to his doctor or physical therapist before starting it. Claude's research does not replace their guidance.